At a game studio, Leonie copied a plugin's guard script to a Linux server that her team opens from Claude Desktop over SSH. The script pipes its input through `jq`, which the server doesn't have, and it calls `python3` by its short name, while several developers keep their own Python builds in their home folders.

When a plugin's hook is copied into Claude Code managed settings on an SSH remote machine, the programs that its scripts call, such as `python3` or `jq`, have to be installed on that machine. Leonie installs both.

She then names each program by its full path, choosing locations outside users' folders. The full paths go in three places: the calls inside the scripts, the scripts' first lines, and the hook's `command` value. If her later test of the hook fails, the programs are one of the things to recheck, along with the variables and the folder's permissions.